A math tutor who codes on weekends is making fill-in-the-next-number worksheets in Python with Claude on Google Cloud's Vertex AI. He cuts the count off at five, gets `"1, 2, 3, 4, "`, and has added cleanup code to trim the dangling comma and space.

A more precise stop sequence makes the cleanup unnecessary. A stop sequence is a string that ends Claude's response when generated and is not included in the output, so putting the separator inside it removes the separator too. The Claude Academy course on Claude with Google Cloud's Vertex AI compares both versions:

```python
messages = []
add_user_message(messages, "Count from 1 to 10")
answer = chat(messages, stop_sequences=["5"])     # "1, 2, 3, 4, "
answer = chat(messages, stop_sequences=[", 5"])   # "1, 2, 3, 4"
```

`add_user_message` adds a user message and `chat` sends the request. Both are the course's own helpers. The tutor switches to `[", 5"]`.